**`httpx-aiohttp` and the `anthropic` Python SDK 1.x**

`httpx-aiohttp` is a package to drop when a project upgrades the `anthropic` Python SDK from 0.x to 1.x, the release line whose HTTP layer is `httpx2` in place of `httpx`. If the project's dependency manifest lists it, delete the entry. For an environment where it is already installed, uninstall it with pip. When someone else will finish the upgrade, give them this command along with the install or lock command:

```bash
pip uninstall httpx-aiohttp
```